Uploading a custom skill for Claude Managed Agents (beta) does not involve the Files API, even though the skill consists of files: a `SKILL.md` plus any supporting material in one directory. The bundle is sent straight to the API that creates the skill and returns its `skill_*` ID, which is the Skills API.